Priya, a mobile developer, configured Claude Code so unanswered questions close after a minute. Now she worries that a question will vanish while she is still staring at it, weighing two database options.

The timer behind `askUserQuestionTimeout`, the setting that auto-closes multiple-choice questions from Claude Code's `AskUserQuestion` tool, has three safeguards for her case. It doesn't count down while her terminal reports that its window is focused, so reading the question in the focused terminal costs no time. During the last 20 seconds it shows a countdown, warning her before the dialog closes. Pressing any key restarts the timer.

If Priya switches to a browser to compare the databases, she can return to the terminal and tap a key for a full fresh interval.